**Shell-command rows in Claude Code don't restart after a dead host**

A background session holding a conversation can be revived with `Enter` in agent view or `claude attach` after its terminal host process dies, but a row running a shell command cannot. Its output is lost, Claude Code won't execute the command a second time for you, and rerunning it means dispatching the command again yourself. Such a row is labeled `terminal host process died — its output is gone; the command was not run again`.